A café owner signed up for several monthly services at home and stopped looking at the charges long ago. She suspects that one of them costs more than it did when she joined, but small amounts are easy to overlook.

This is the very example that the Claude marketplace listing for the Moneytree plugin gives under "Keep sight of the whole picture". The listing says that users can "Never miss the small things, like a subscription that quietly gets more expensive over time." Moneytree is connected to Claude to bring all of a user's finances into one place, so that minor charges sit in the same view as everything else and can be explored through conversation. After adding Moneytree to Claude from its marketplace page, the café owner can ask whether any of her subscriptions have become more expensive over time.